**Q: My Claude Agent SDK progress list keeps showing tasks that Claude dropped. I was waiting for some separate delete call. How do removals actually come through?**

A removal is a `TaskUpdate` call with `status: "deleted"`. When your tracker sees that status, remove the task from its map. For any other update, ignore task IDs you don't know, and apply the new `status` and `activeForm` (the label shown while a task is in progress) to the stored task. In TypeScript, with `tasks` as your map keyed by task ID and `input` as the block's input:

```typescript
const taskId = input.taskId ?? input.id ?? input.task_id;
if (!taskId) return;
if (input.status === "deleted") {
  tasks.delete(taskId);
  return;
}
const task = tasks.get(taskId);
if (!task) return;
if (input.status) task.status = input.status;
const active = input.activeForm ?? input.active_form;
if (active) task.activeForm = active;
```

Rerender your display after a deletion or an applied update.